Enabling HIPAA, operating under FERPA or zero data retention terms, running a hybrid deployment, or being in a government or national cloud each rules an organization out of blocking files and email from Claude by Microsoft Purview label. An organization on an Enterprise plan with none of these conditions can use the feature, which is called sensitivity label blocking and is in beta.